Retrieval Augmented Generation (RAG) over a financial report matches each question to the right chunk, meaning a smaller piece of the report. For "What risk factors does this company have?", the system identifies and retrieves the "Risk Factors" chunk. The prompt to Claude then holds the question and the retrieved text, for example in `user_question` and `financial_document` tags:

```
<user_question>
What risk factors does this company have?
</user_question>

<financial_document>
(text of the Risk Factors chunk)
</financial_document>
```

Claude gets focused, relevant context in place of the entire report.